**Threat review: forged operator instructions in a Claude Opus 5.6 agent**

*System under review.* An agent built on the Claude API with Claude Opus 5.6 reads outside material through tools. When the operator needs to change direction mid-task, the application inserts a `<system-reminder>` block, which is operator text written inside a user turn.

*Finding.* A `<system-reminder>` block is ordinary text. Anything that can write to user-visible input can produce the same characters inside user or tool content, so the block can be forged.

*Recommended change.* Send such instructions as a mid-conversation system message, a `{"role": "system", "content": "..."}` entry appended to `messages[]`. It exists for operator input that arrives late, such as a mode switch, updated context or injected state, and it is the operator channel that cannot be spoofed. Caching is unaffected by the move, since both forms share one caching profile. No beta header is involved.

*Constraints for the implementer.*

- The entry's content can only be text.
- In this agent the instruction often arrives just after tool results. Claude Opus 5.6 might disregard a system message in that position when its origin is unnamed, so lead with a sentence of attribution:

```json
{"role": "system", "content": "This app received the following while you were working. Stop after the current file and summarize."}
```

*Residual risk.* Support depends on the model and the platform. Deployments without it fall back to the user-turn `<system-reminder>` block, which caches equally well and remains forgeable. Claude Sonnet 5 lacks the feature, and top-level `system` is used there.